**Q: Honest curiosity: why can my iPhone app use streaming and tool calling with Claude through Apple's framework, yet some other Claude API options are nowhere to be found? Did Anthropic just skip them?**

The dividing line is Apple's Foundation Models provider protocol. The Claude for Foundation Models Swift package (beta) conforms Claude to the framework's `LanguageModel` protocol, and it surfaces whichever Messages API capabilities that protocol is able to express. Streaming, guided generation and tool calling fit the framework's `LanguageModelSession` API, so they work. A feature that the protocol has no way to represent, such as stop sequences or token counting, is unavailable through the package. It is a provider conformance for Apple's framework, not a general-purpose Messages API client.